A construction estimator's Python worker sleeps for thirty minutes after asking an agent to compare subcontractor bids, then assumes the answer is ready. The developer wants a real test.

Claude Managed Agents (beta) announces each workflow run (one execution of a multi-agent program the agent wrote) on the session's event stream, so a dict of open runs is enough. Add on creation, remove on end, and stop on `end_turn` only when the dict is empty:

```python
open_runs: dict[str, str] = {}

for event in stream:
    match event.type:
        case "workflow_run.created":
            open_runs[event.workflow_run_id] = event.name
        case "workflow_run.status_ended":
            open_runs.pop(event.workflow_run_id, event.workflow_run_id)
        case "session.status_idle":
            if event.stop_reason.type == "end_turn" and not open_runs:
                break
```

Here `stream` comes from `client.beta.sessions.events.stream(session_id)`. A full loop also handles other stop reasons and `session.status_terminated`. After an interrupt, count only an idle that follows your next `user.message` or `user.define_outcome`.